A newly hired maintenance technician searches for one repair detail and is handed decades of manuals, records and notes. The information she needs is probably in there, but the volume makes it hard to find.

IFS, the global software company whose industrial knowledge stands behind IFS Nexus Black, deals with this volume by using Claude's Skills. According to Anthropic's customer story on IFS Nexus Black, Skills helps IFS manage the complex context that comes with decades of industrial data. The stated effect is that engineers get relevant, accurate information without drowning in documentation. The story presents Skills alongside two other pieces of the company's work on Claude: multimodal analysis of equipment images in Resolve, IFS Nexus Black's AI assistant for engineers, and the Model Context Protocol (MCP), which makes connections between systems easier. Skills is the piece that concerns the technician's documentation problem.